**If Terraform rejects the runner pool part of a Claude Tag apply, the other settings on that resource still get saved, right?**

No, none of them do. With the Claude Tag Terraform resources (beta, Claude Enterprise organizations only), an apply that would change or clear the ID of a stored restricted runner pool fails with `runner_pool_restricted`, and nothing from that channel or workspace resource is stored. A new `model` or `instructions` value in the same resource is dropped along with the pool change.

Two less obvious cases hit this error too: the first apply of a resource, and an apply of `settings = {}`, which clears `environment_id` with the other four clearable settings. To get past it, set `environment_id` to the pool's `ccpool_` ID and apply again.